**Web pages that reach printers and local apps in a third-party deployment**

An IT administrator at a print shop manages Claude Desktop as a third-party (3P) deployment, where the app runs on the organization's own provider setup. Staff use the built-in browser (`builtinBrowserEnabled`), and he wants to know what happens when a website tries to contact a label printer on the shop network or a helper app on an employee's PC.

For 3P deployments, Claude Desktop v4.4212.0 (2026-10-29) added a per-site "Local network access" setting to the built-in browser. When an https site first tries to reach an app on the computer or a device on the network, the user is asked whether to allow it. The administrator's own control has a limit: `builtinBrowserBlockedDomains` can block devices, but it cannot block local apps. He can use it for the printer, while the helper app remains subject to the employee's answer.